**Q: I run Claude Code from a script with `--mcp-config` and parse the JSON stream. How can the script tell that one of my MCP servers got skipped because of a bad entry?**

Look at the `system/init` event. In runs using `--output-format stream-json`, Claude Code also reports a skipped `--mcp-config` entry in that event's `mcp_server_errors` field, which lets a script detect that the Model Context Protocol (MCP) server never loaded. One cause of a skipped server is a JSON entry with a `url` but no `type`: Claude Code reads an untyped entry as a stdio server and treats the combination as a configuration error. Have your script read `mcp_server_errors` before it assumes that every configured server is available.